The Claude Opus 5 generation splits in two on whether adaptive thinking, the Claude API mode where the model determines when and how much to think, can be switched off.

| Model | ID | Adaptive thinking |
| --- | --- | --- |
| Claude Opus 5.6 | `claude-opus-5-6` | Always on, cannot be turned off |
| Claude Opus 5.5 | `claude-opus-5-5` | Always on, cannot be turned off |
| Claude Opus 5 | `claude-opus-5` | On by default |

Claude Opus 5 turns it off when the request sends `thinking: {"type": "disabled"}` with `effort` at `high` or below.